Budgeting for a log analysis service, an engineer plans to send about 300,000 tokens of server logs per incident. He wonders whether very long prompts carry a surcharge, and he is considering Claude Haiku 5.5 among other models.

On the Claude API, long-context requests are billed at standard pricing, with one exception. On Claude Haiku 5.5, prompts over 100,000 tokens cost more. On the other models, a long prompt is billed at that model's standard pricing.

His 300,000-token prompts are past the Claude Haiku 5.5 threshold, so an estimate for that model has to use the higher pricing for prompts over 100,000 tokens. If he trims the logs so that a prompt does not exceed 100,000 tokens, the higher price doesn't apply. An estimate from the token counting API before sending shows which side of the threshold a prompt is likely to fall on.